While debugging a travel-itinerary builder, an engineer logs the model's reasoning to see why it orders stops the way it does. On Claude Haiku 4.5 the log held readable summaries. After the switch to Claude Haiku 5.5, each entry is an empty string, and she assumes the logger is broken.

The logger is reporting what it receives. By default, Claude Haiku 5.5 returns thinking blocks whose `thinking` field is empty, with only a `signature` filled in. An empty field is the normal result unless the request asks for the text.

To receive summarized thinking, as Claude Haiku 4.5 provided, she adds a `display` value to the `thinking` field of her Messages API request:

```json
"thinking": { "type": "adaptive", "display": "summarized" }
```

With that setting, the blocks carry a summary of the model's thinking for her log to record.